**Path parameters `plugin_id` and `target`**

The Plugins API's Set Plugin Installation Setting path, `/v1/organizations/plugins/{plugin_id}/installation_settings/{target}`, has two string parameters. `plugin_id` is the ID of the Plugin and starts with the prefix `plugin_`. `target` names whose setting gets written and takes one of two forms: the literal word `organization` selects the Plugin's organization-wide setting, and an RBAC Group's ID, prefixed `rbac_group_`, selects that group's own setting. The API is limited to Claude Enterprise organizations without HIPAA readiness enabled.